Real-time retrieval and respect for permissions are the two data-handling claims attached to a CRM (customer relationship management) plugin that lets users work with their records in natural language through Claude. Both claims appear in a single sentence of the plugin's listing in the Claude marketplace, and they apply to the user's own data in Clarify, the product the plugin connects to Claude.